**What attaching or editing a Bundle leaves in the feed**

After a script attaches a Bundle through the beta Claude Tag API, which is for Claude Enterprise organizations only, the Activity Feed gains `ccr_agent_proxy_profile_bound` and no other event. Detaching a Bundle shows up as `ccr_agent_proxy_profile_unbound`. New plugins, different repositories or rewritten instructions on a Claude Tag Bundle all share one event name, `ccr_agent_proxy_profile_updated`.